A member's removal from a Claude Enterprise organization doesn't take their data out of the organization's retention rules. If the Enterprise organization has configured custom data retention settings, the removed member's data remains subject to them. Memory falls outside this: for members who have left the organization, memory isn't covered by custom data retention.